**Quick rundown: what can Picsart Media Studio be used for?**

The Claude marketplace listing for Picsart Media Studio names six uses:

1. Starting from a template.
2. Using your own media.
3. Editing and assembling videos.
4. Adding captions.
5. Reframing videos.
6. Previewing and exporting.

Each use comes with a sample prompt in everyday language. For reframing, the sample is "Reframe this video to 9:16, following the speaker instead of center-cropping." For previewing and exporting, it is "Show me a few frames, then render it as an MP4 and a GIF." Whichever use you choose, the result is an editable scene that can be refined and rendered again.